`$ANTHROPIC_CONFIG_DIR` is the root folder for OAuth profiles that the Anthropic CLI (`ant`) saves at `ant auth login`. Each profile has two files beneath it:

| File | Contents |
|---|---|
| `configs/<profile>.json` | settings |
| `credentials/<profile>.json` | tokens |

By default the folder is `~/.config/anthropic/` on Linux and macOS and `%APPDATA%\Anthropic` on Windows. One exception applies on Linux and macOS: with `XDG_CONFIG_HOME` set, `ant` uses `$XDG_CONFIG_HOME/anthropic`.